An aquarium's overnight job summarizes water-quality readings through the Claude API. Twice now it has broken because the job ran on a staff member's own credential and that person was removed from the workspace, the division of the Claude Platform organization that holds the project.

A service account key fits unattended jobs like this one. It is tied to a service account rather than to the person who created it, so it keeps working even if that creator is removed. A personal key, by contrast, stops working in a workspace shortly after its user is removed from it.

One removal does affect a service account key. When the service account itself is removed from a workspace, its key stops working in that workspace shortly afterward. The aquarium should keep the service account assigned to the workspace for as long as the job runs, and remove it to cut the job off.